How does a Model Context Protocol (MCP) client learn whether a server supports tasks when no capability is declared? The original tasks design answered that the client finds out by trying. It augments a request with task metadata, and if the server turns out not to support tasks, it relies on the direct response instead, which removes the need for complex handshakes or feature-detection protocols. The lack of support shows up as errors from calling `tasks/get`. SEP-1686 (created 2025-10-20), a historical design record that omits later protocol changes, describes this implicit detection model.